A studio writing an interactive fiction game wants the Claude API to tell it why long story prompts sometimes miss the prompt cache. The lead developer is curious how the API can compare a request with an earlier one, and asks whether it keeps a copy of the story text to do so.

It does not. Cache diagnostics, enabled by adding a `diagnostics` object to a request, stores a fingerprint keyed by the response `id`. That fingerprint holds only hashes and token-count estimates, and raw prompt content is never part of it.

Three more limits apply. Fingerprints are kept for a limited time. They are scoped to the studio's organization and workspace. They serve no purpose other than the comparison, which happens when a later request passes the `id` as `diagnostics.previous_message_id`. Requests that leave out the `diagnostics` object have no fingerprint stored at all.